Before citing a before-and-after comparison of two agent designs in a team review, a machine learning analyst needs the exact conditions under which it was run. For the support-desk example in Anthropic's GitHub repository anthropics/single-agent-loop-kit, those conditions are recorded. The v1 variant, which folded the returns subagent into the main agent, was made on the branch `fold-returns` and run on 2026-10-08 with these settings:

```
KIT_MODEL=claude-opus-5
--reps 2
```

That means two reps per variant, and v1 was compared with the baseline, the system as it started. The run was scored on the twelve tasks the eval had then, t01 to t12, which gave 24 graded rows and 24 traces for each variant, with no harness errors. The eval has nineteen tasks now; t13 to t19 were added afterwards and were not part of this run.